A user's video is not ready at the moment `onUserJoin` fires in the Windows Zoom Video SDK, so a `subscribeWithView` call on that user's canvas there produces an error. The right place is the later delegate callback `onUserVideoStatusChanged`, and only after `user->GetVideoPipe()->getVideoStatus().isOn` is true. The video-sdk skill of the partner-built Zoom plugin, in Anthropic's knowledge-work-plugins repository, names this common mistake "Subscribing Too Early."

```cpp
void onUserVideoStatusChanged(...) {
    if (user->GetVideoPipe()->getVideoStatus().isOn) {
        user->GetVideoCanvas()->subscribeWithView(hwnd, ...);
    }
}
```